**Stopping MCP servers that users and repositories add to Claude Code (Claude Desktop on 3P)**

An administrator of a third-party (3P) Claude Desktop deployment can keep Claude Code from connecting MCP servers defined in a user's Claude Code files, in a repository's sub-agent files or in its `.mcp.json`. Servers added by users inside the app keep connecting, and those from plugins keep running. The value that does this is `["mcp"]`; `hooks`, `agents` and `skills` are accepted but change nothing. It belongs on `strictPluginOnlyCustomization`, supported from version 19.56994.0. Absent `parentSettingsBehavior: merge`, Claude Code managed settings usually prevail.

```json
{"strictPluginOnlyCustomization": ["mcp"]}
```